**My manager wants two things about a Claude Enterprise role: what it grants today, and a log of how it got that way. One endpoint or several?**

Those are two separate lookups in the Compliance API. List Compliance Role Permissions answers the first request by returning the permissions currently granted to a role. The second request is about history, which comes from the Activity Feed. Query the feed for RBAC (role-based access control) activity types to audit past role assignments and permission changes. `rbac_role_assigned` and `rbac_role_permission_added` are two examples of those types, not the complete set. If you first need the role's ID, List Compliance Roles returns it in the `id` field, along with the role's `name` and `description`.